**If I log in to a site during a Cowork task, that login disappears when the task ends, doesn't it?**

No, it persists. In the built-in browser of Claude Cowork, part of the Claude Desktop app, you can sign in to sites as you go, and Claude remembers those logins across Cowork sessions so you don't have to sign in again.

The consequence is that anything you sign in to inside the built-in browser is available to Claude in future Cowork sessions on that computer, not only in the task where you logged in. Be deliberate about which sites you sign in to, particularly ones that handle money or personal information.